**My Claude Code mod has several `userConfig` settings. Do I have to pass every one of them in each test, or edit the manifest to try a different value?**

Neither is needed. The `options` field of `test()` in `claude-code/testing` sets the `userConfig` values for the mod under test, and you list only the ones you want to choose. Your mod's `register(on, options)` function receives those values, with the manifest's defaults filled in for any that the test omits.

```typescript
test('uses a custom greeting', { options: { greeting: 'yo' } }, async ($, on) => {
  // register receives { greeting: 'yo' } plus the manifest's other defaults
})
```

The `options` field sits in the object between the test's name and its body, the same object that takes `timeoutMs` for the test's timeout.